By default, each person's settings toggle in the Claude Code desktop app decides whether Claude has tools for the iOS Simulator pane, provided no other organization setting has turned them off. A managed value of `false` leaves that arrangement as it is. To override the personal toggle and block the tools, an administrator sets `disableMobileSimulatorTools` in `managed-settings.json` to the JSON Boolean `true`, the one value that has an effect:

```json
{
  "disableMobileSimulatorTools": true
}
```